The deletion-request response template in the dsar-response skill of Anthropic's claude-for-legal privacy-legal plugin contains two tables and a statement on processors. "What we deleted" gives category, system and deletion date. "What we retained and why" gives category, reason and retained-until date:

```markdown
| Category | Reason | Retained until |
|---|---|---|
| [Transaction records] | Legal obligation (tax record retention, [cite law]) | [date] |
| [Backup snapshots] | Will be deleted on next rotation | [date] |
```

The letter then states which third-party processors have been instructed to delete the requester's data from their systems.